Opening a Claude Messages API stream and then gathering its events into a full `Message` takes two steps, and five Anthropic SDKs name the first step something other than `.stream()`. A Rust program starts with `.create_stream()` and gathers with `.accumulate()`. Go starts with `.NewStreaming()` and gathers with `message.Accumulate()`. In C#, `.CreateStreaming()` is followed by `.Aggregate()`. PHP opens with `->createStream()` and Java with `.createStreaming()`, and those two languages share a helper name, `MessageAccumulator`.